Anthropic's official SDKs give a server one way to contact the Anthropic API and send requests to Claude. Anthropic provides them for five languages: Python, TypeScript, JavaScript, Go, and Ruby. An SDK is optional, because a server can also make plain HTTP requests to the same API. Both methods belong on the server, since requests require a secret API key that must never be exposed in client-side code.